**The Claude Enterprise security center is a snapshot from some scheduled scan, right? So a fix I make won't show up for a while?**

No, it doesn't work from a scheduled scan. The security center, the page in Organization settings that compares your Claude settings with Anthropic's recommendations, checks your organization's configuration every time the page loads. The controls it checks automatically therefore reflect your settings as they currently stand. If your organization has the Compliance API, you can read the same results through that API as well. The security center was in beta when Anthropic announced it on November 5, 2026.